Anthropic's initial legal plugin for Claude launched in early 2026. A plugin bundles skills, subagents and connectors into one installable package. The later legal plugins listed in Anthropic's guide for the legal industry expand beyond that first one and are aligned to more specific practice areas, reflecting the fact that lawyers have different areas of expertise and focus.